**Moving from Messages API to Managed Agents: do I lose languages?**

*Our Arabic and French assistant runs on Claude's Messages API today. We're rebuilding it on Claude Managed Agents, and I'd like to know whether language handling must be set up again.*

Nothing needs to be switched on. Multilingual support is always on in Managed Agents, just as it's always on in the Messages API, and it covers all models.

Check your platform before migrating. Multilingual support through Managed Agents is available on the Claude API, Claude Platform on AWS and Claude Models on Google Cloud (Anthropic managed). For Amazon Bedrock, Amazon Bedrock (bedrock-runtime), Claude Models on Google Cloud (Google managed) and Microsoft Foundry, only the Messages API is listed. Keep stating the target language explicitly, since that improves reliability in production.